Each resuming request in Resumable Messages carries a prompt that includes output from earlier in the turn, billed as input when the model sees it. Resumable Messages is a beta Claude API feature for continuing a paused turn. Because the prompt grows this way, the earlier output can trigger long context pricing. The effect applies on some models, not all, so whether it matters depends on which model serves the turn.